**New to Claude Code. When Claude hands part of a task to a subagent, does it stop and wait until the subagent is done?**

Not by default, as of Claude Code 2.1.198. A subagent is an agent that Claude launches to handle a delegated task, and the July 1, 2026 release made subagents run in the background by default. Claude keeps working while they run and is notified when they finish.

If a colleague tells you that their subagents already ran in the background before that date while someone else's did not, both accounts can be right. The behavior had previously been a gradual rollout, and 2.1.198 made it the default. You can see which version you have with `claude --version`.